**Opening a link from the add-in depends on the sign-in**

A consultant pastes a web address into Claude in PowerPoint and asks for a slide based on the page. Her firm connects the add-in through a third-party platform, and the page is never retrieved. A friend at another company, doing the same thing, gets the slide.

The Claude for M365 add-ins have two web tools with different conditions. Web fetch, which retrieves a page from its address, runs only with a Claude account sign-in. Web search runs with a Claude account sign-in and also on certain third-party platform connections, so whether she has it depends on which connection her firm uses.

For an administrator reading a custom OpenTelemetry collector, the organization's own telemetry endpoint, the same rule applies: web fetch calls come only from sessions signed in with a Claude account.